Priya runs marketing for a small software company and is browsing Claude add-ons for help with search terms. Before installing anything, she wants to know who built a given plugin and whether Anthropic has confirmed who that developer is.

One candidate is Keyword Research Skills - Automations.app, a plugin in the Claude marketplace. Its listing names Automations.app as the maker and shows the developer tier Verified. That label has a specific meaning: Verified plugins come from developers whose identity Anthropic has verified. It speaks to who the developer is, which is the question Priya asked. The marketplace files the plugin under three categories, Marketing, APIs and Websites, and its page has an "Add to Claude" link, which opens in a new tab.